**If I'm already doing PKCE with Claude Platform OAuth, is `state` redundant?**

Send both. A pushed authorization request (PAR) in Claude Platform OAuth (beta) includes `state` along with the PKCE fields `code_challenge` and `code_challenge_method`. `state` is a random, single-use value of up to 2,048 characters, and you check it on the callback. The challenge is `BASE64URL(SHA256(code_verifier))` without padding, the verifier is 43 to 128 characters long, and the method is `S256`.

In Python, using only the standard library:

```python
import base64, hashlib, secrets

state = secrets.token_urlsafe(32)
code_verifier = secrets.token_urlsafe(48)  # 64 characters
digest = hashlib.sha256(code_verifier.encode()).digest()
code_challenge = base64.urlsafe_b64encode(digest).rstrip(b"=").decode()
code_challenge_method = "S256"
```

Keep the verifier, because the code exchange at the token endpoint needs it.